The alts-brief skill, one of the workflows in Anthropic's Claude for Financial Advisors plugin, treats allocation simulations as out of scope. The skill builds a brief on a household's alternative investments (alts) and compares their share of the portfolio with the target, but it does not model a different allocation. When an advisor asks a question like "what if we added 10% private equity?", the skill tells Claude to say that scenario modeling is outside this brief.